**Choosing the first look at a new page**

On arriving at a typical page, an accessibility tree read is often cheaper in input tokens than an image, and it supplies tags like `[ref_2]` that Claude can act on at once. An image is still needed for questions about rendering state, pictures or visual layout. In the Claude API's browser use tool these observations are `read_page` and `screenshot`. For a large page, `read_page` returns a focused subtree when given a container's `ref` or this input:

```json
{ "filter": "interactive" }
```